Developers on one bank's internal tools team all work differently. One lives in a command line, another never leaves her editor, and their manager spends most of the day in team chat. He wants a coding assistant that doesn't force everyone into the same window.

Claude Code, Anthropic's coding tool, lets enterprise teams build, debug and ship using natural language from the terminal, IDE, Slack or the web. Anthropic describes it as working wherever the team does. The command-line developer can use it from the terminal, the editor user from her IDE, and the manager from Slack, while anyone can reach it on the web. In each place, the request is written in plain language. Claude Code is included in the Claude Enterprise plan.